**Decision guide: does LMTY Skills match the research task?**

LMTY Skills, found among the Claude marketplace plugins as `competitive-skills-by-lmty`, is a set of AI skills for researching companies and markets. Two questions help in judging whether it suits a piece of work.

**Is the task one that the plugin claims to cover?** Its marketplace listing describes four jobs, and a task can be checked against each.

- If the aim is to learn about a business, the listing says that the skills can research any company.
- If the aim is to keep up with change, the listing says that they track how the user's market and competitors are moving.
- If a competitive deal is ahead, preparing for such deals is a stated use.
- If the question is about the user's own public standing, the listing offers a way to see what people say about the user in public.

**Does the task call for what a connection to LMTY provides?** The listing invites users to connect LMTY and names three things that come with doing so: public company profiles, the competitors that the user tracks, and market history. All three are presented as what a user connects LMTY for. Someone who wants their tracked competitors or the history of a market at hand should therefore plan on making that connection.